A usage dashboard at a genealogy site shows token counts jumping the day its letter-transcript summarizer left Claude Sonnet 4.5 for Claude Sonnet 5.6. Traffic is flat and the prompts are untouched, so the developer suspects a duplicate-send bug.

A rise of this kind is expected. The same text produces about 30 percent more tokens on Claude Sonnet 5.6 than on Claude Sonnet 4.6, Claude Sonnet 4.5 or Claude Sonnet 4, so a transcript that counted 10,000 tokens now counts roughly 13,000. The price per token is lower than on those three models, and a cost estimate has to multiply the lower rate by the larger count.

A move from Claude Haiku 4.5 gets no such offset. The text yields about 30 percent more tokens there too, and Claude Sonnet 5.6 has the higher price per token.